**When can `4471B` be matched to `PN-4471-B`?**

One condition decides it: dropping the prefix from the parts listed on the `parts` tab must leave exactly one part that matches. Only in that case is the missing prefix treated as a normalization, and the prefix involved has to be stated. The rule comes from the Claude for Manufacturing plugin's `data-consolidate` skill, which places it within rung 3 of the ladder of key normalization rules that it applies in order before joining ERP data and plant exports.